**Q: I have a big change coming and I want to see Claude Code's approach before it gets going. Is there a way to make it stop and show me first?**

That's what plan mode is for. In plan mode, Claude reads files and proposes a plan before it starts the work, which suits any change you want to review first. Launch Claude Code in that mode with:

```bash
claude --permission-mode plan
```

To confirm that it's active, look at the status bar, which shows `⏸ plan mode on` for as long as plan mode is in effect.